The code-reviewer agent of the example `code-quality` Claude Code plugin is shown, in the plugin-structure skill's standard plugin example, being selected automatically after a natural-language request. Its sample review lists critical issues and suggestions by line number, giving each an explanation and a priority such as CRITICAL, HIGH or MEDIUM. The skill ships in Anthropic's plugin-dev plugin. The illustration opens this way:

```
> Review the changes in src/api/users.js

[code-reviewer agent selected automatically]

Code Review: src/api/users.js

Critical Issues:
  1. Line 45: SQL injection vulnerability
     - Using string concatenation for SQL query
     - Replace with parameterized query
     - Priority: CRITICAL
```